**Using the MCP Filesystem Server in Claude Desktop**

The Filesystem Server is a local Model Context Protocol (MCP) server that gives Claude Desktop tools for working with files on your computer. After it is connected, you operate it with ordinary requests. "Can you write a poem and save it to my desktop?" produces a new text file on the desktop. "What work-related files are in my downloads folder?" has Claude scan the downloads and identify work documents. "Please organize all images on my desktop into a new folder called 'Images'" has Claude create that folder and move image files into it. Claude asks for approval before each file operation.